An indie game studio has a Rust setup script for its Claude coding agent. The code that starts a session asks for an environment ID, and the developer doesn't have one yet.

The missing piece is a cloud environment, the Managed Agents (beta) resource that carries settings such as networking and that a session references by ID. In the Anthropic Rust SDK its types come from `anthropic::types::beta::environments`. `EnvironmentCreateParams::new` takes the name, and `.config(...)` takes the cloud configuration with its network setting.

```rust
use anthropic::types::beta::environments::{
    BetaCloudConfigParams, BetaLimitedNetworkParams, EnvironmentCreateParams,
};

let network = BetaLimitedNetworkParams::new();
let params = EnvironmentCreateParams::new("my-dev-env")
    .config(BetaCloudConfigParams::new().networking(network));
let environment_id = client.beta().environments().create(params).await?.id;
```

The `.id` of the response is the value to store during setup. Later the studio passes it to `.environment_id(&environment_id)` when building `SessionCreateParams`.